**Where Claude Tag speaks and what it sees in Slack**

Claude Tag, Claude's presence in a team's Slack channels, is ambient and multiplayer. Each channel has one Claude, and everyone in that channel shares it. Wherever Claude Tag is on, mentioning it guarantees a reply, but it may also reply when nobody has mentioned it.

Its view of Slack has three parts. First, it reads the channels it has been added to, and only there does its own Slack access cover a channel's full history. Second, it can keyword-search public channels throughout the workspace, which is the same search available to any member; this search is unavailable from channels with guests and from Slack Connect channels. Third, private channels it has not joined are closed to it. One exception crosses these lines: when a member allows it, that member's own connectors, Slack among them, can serve their request and reach anything their account can.

These boundaries shape the setup for organizations that handle protected health information (PHI), which must not be submitted to Claude Tag. It should never be invited to a PHI-bearing channel. Because search extends beyond the approved channels, a channel allowlist works only if workspace policy keeps PHI out of public channels; otherwise Claude Tag belongs in a separate, PHI-free Slack workspace.

Outsiders change its behavior too. Claude Tag is off by default wherever a Slack guest is present. A Slack Connect channel is one shared with another company, and there Claude Tag answers only if `How should Claude work in channels with guests`, set on the channel or inherited, has one of two values. An Owner or a Claude Tag admin can choose `Channel only`, while `Full access` is an Owner's choice alone. With either value, Claude Tag works with limited access in a Slack Connect channel.